**Adding plain text to context from a Claude Code hook**

A hook script in Claude Code can put plain text into Claude's context just by printing it, but only on SessionStart, UserPromptSubmit and UserPromptExpansion. This is what makes a state-preserving hook work, such as one that prints a summary after compaction. On most other events the same text is ignored, while JSON on standard out is parsed. These rules for standard out apply when the hook reports success, which it does with exit code 0.